# Worked example: interpreting a tool call in a remote session transcript

Suppose the Compliance API's retrieve remote session messages endpoint returns a session in the form of the user's chat messages, as it does for some products. An `assistant` entry contains this block:

```json
{"type": "tool_use", "id": "toolu_01AbC...", "name": "search_notes",
 "input": "{\"query\": \"launch plan\"}", "truncated": false}
```

`input` is a JSON-encoded string rather than an object. It shows what the assistant asked for, before any change by the user, and the user may not have seen the call. A `user` entry with `sent_by_user_id` null holds the result:

```json
{"type": "tool_result", "name": "search_notes", "tool_use_id": "toolu_01AbC...",
 "is_error": false, "content": [{"type": "text", "text": "Launch plan..."}],
 "truncated": true}
```

`tool_use_id` links the result to its call. Only text items appear in `content`, and they can include sensitive data and other people's messages.

**Why is the result truncated?** One candidate is `tool_result_max_bytes`, which limits each text item in a result. Its counterpart, `tool_use_input_max_bytes`, limits each tool-use input. Each defaults to 10000 bytes, has a maximum of 2147483647, and cuts on a code-point boundary. Repeating the request with `tool_result_max_bytes=-1` asks for the server maximum, while `0` is invalid. If the result was withheld, the flag stays true at any limit.

**Did the call run?** The transcript cannot settle that. An entry with `role` `control` may hold the permission request or an `allow` answer, yet neither an `allow` nor a result is proof of execution. Calls and approvals can be incomplete, and withheld calls can be represented by an `assistant` entry with `content_unavailable` true.